Preparing a reading list for his team, an engineering manager wants an example of a software company that published a project openly and then had one of its founders explain the thinking in public.

freee fits the request. The company released freee-mcp as official open-source software (OSS), and freee Co-Founder and CAIO Ryu Yokoji devoted part of a Code with Claude session to the design philosophy behind it. The manager can add that session to the list and note its other subjects: the guardrails that let AI fully run core operations like accounting and payroll, and the shift of customers becoming builders. The design philosophy of freee-mcp is the first of the three topics that the session page says Yokoji walks through.